**Q: Two lot questions for TRES Finance: how do I find lots sitting at a loss, and how do I confirm disposals follow our FIFO or LIFO setting?**

The `tres-report-advisor` skill in the TRES Finance plugin for Claude Code uses a different report for each. For tax-loss harvesting it recommends Cost Basis Stack Per Wallet (`COST_BASIS_STACK_PER_ACCOUNT`), filtered for lots with negative unrealized gains. The Unrealized Gain ($) column shows which lots are underwater. To verify FIFO (first in, first out) or LIFO (last in, first out), it recommends Cost Breakdown (`COST_BREAKDOWN_RAW_TRANSACTIONS`). That report shows which acquisition lot was consumed in each disposal, so you can check that the lot ordering matches your cost basis method.